The proof endpoints of the Access Transparency transparency log (beta), found under `/v1/compliance/transparency_log/` in the Compliance API, are conveniences. `GET /inclusion` returns an inclusion proof, which shows that one event sits at its position under a signed checkpoint. `GET /consistency` returns a consistency proof running from a checkpoint you hold to the latest one, which shows that the log only grew in between. Neither response needs your trust. You check the hashes it contains against a signed checkpoint, or you skip the endpoint and compute the same proof from Merkle hash tiles.